How many requests did last night's screening outage touch? A developer at a weather-app company tries to answer by counting audit entries and finds a single one for forty minutes of downtime.

The count is correct. The company uses Inference hooks, the Claude Enterprise feature that has an AI security server allow or deny requests to Claude, and its circuit breaker tripped after sustained server failures. A trip produces one `inference_hooks_circuit_breaker_tripped` activity in the organization's Activity Feed, not one for each affected request. That activity is recorded only with the Compliance API enabled.

While the breaker is tripped, no per-request Inference hooks activities are recorded, so the trip activity is the feed's only record of that window. The breaker's automatic recovery isn't recorded in any mode either. The developer can learn from the feed that the trip happened, but not the number of requests it affected.